Opening a `claude-cli://` deep link produces a Claude Code session in a fresh terminal, outside any corporate launcher set through `CLAUDE_CODE_PROCESS_WRAPPER`. An administrator who wants to close this gap has to act early, because timing decides the result. For a user who has never run Claude Code, deep links can be kept from opening sessions. For a user whose handler is already registered, the links go on working, as the handler is left in place. The control is the value `"disable"` in the `disableDeepLinkRegistration` setting, applied before the user's first run.